A product designer at a telecom company watches recordings of support calls. Customers hesitate over which number on the screen to read aloud, and some agents open their join page from a link they bookmarked earlier.

Both habits are addressed in the cobrowse-sdk troubleshooting guide of the Zoom plugin for Claude. To avoid PIN mix-ups in a Zoom CoBrowse SDK integration, where the agent enters a PIN to join the customer's session, the guide advises displaying exactly one primary PIN in the UI and labeling it clearly as "Support PIN". Provisional or debug PINs should not be surfaced to users. The authoritative value is the one from `session.on("pincode_updated")`.

For agents, the advice concerns links. When opening the agent page with `?pin=...`, the guide prefers freshly generated links and says to avoid stale bookmarks. The designer's revised screen shows a single labeled PIN.